Teardown is the point at which a Claude Managed Agents self-hosted worker deletes a session's local memory copy. The SDK worker (`EnvironmentWorker` in Python, TypeScript or Go) downloads each attached memory store to `/mnt/memory/<store-name>/` and removes those files when the session is torn down. A worker that is killed never performs the deletion, so the copy stays on your filesystem. The `ant` CLI worker does not mount memory stores, and self-hosted sessions on Claude Platform on AWS or Claude Models on Google Cloud (Anthropic managed) can't use them.